Lena often types `!` in Claude Code to run a shell command herself, such as a quick directory listing, only so the output lands in the conversation. After an update, Claude began replying to every one of those commands, and she wants the quiet behavior back.

The change came in Claude Code 2.1.186 (June 22, 2026), which made `!` bash commands trigger Claude to respond to the output automatically. Previously the output was added as context only. To keep that earlier behavior, Lena adds this to settings.json:

```json
{
  "respondToBashCommands": false
}
```

Someone who likes the automatic replies leaves the setting alone. A related addition followed in 2.1.193 (June 25, 2026), when bash mode (`!`) gained live file path autocomplete.